After months of work, the maintainer of an official Model Context Protocol (MCP) SDK believes his library deserves a higher ranking. He also thinks one of the rules for ranking is unfair and wants it rewritten.

Both requests go to the MCP SDK Working Group, which operates the SDK Tiering System. Running it means reviewing tier advancement requests, applying relegation criteria, and maintaining the published tier assignments. The two requests need different levels of approval, though. Moving his SDK up a tier, or moving any SDK down, is settled by working group consensus alone. Changing the tiering criteria takes an extra step: the working group must first reach consensus, and the Core Maintainers must then approve the change. His advancement request can be resolved inside the group, while his proposed rule change cannot.